**Q:** I'm brand new to Claude Managed Agents (beta). Before I enable dynamic workflows, do I have to create all the worker agents myself?

**A:** No. With dynamic workflows, the session's agent writes a workflow, and a run executes it across session threads, which are context-isolated event streams with their own conversation history. Each of a run's threads runs one of two kinds of agent: an agent that you listed in `workflows.predefined_agents`, or an agent that the workflow itself defines. The list is optional. With no list, the workflow defines every agent it runs. You don't set up the threads either, because the server creates session threads for the run as its workflow needs them.